On Claude Platform, the pattern named streaming thinking summaries puts two things in front of a user, in order. A summary of Claude's thinking comes first, displayed as it arrives over the stream, and the answer follows it. The purpose is to let people see how Claude reached its answer. A Claude API request turns it on by setting `display` to `"summarized"` in the `thinking` field, on a supported model such as `claude-opus-5-6`. Claude can skip thinking for a given request, so a summary is not guaranteed on every response.